**Why audience size affects how a Claude skill is tested**

A skill rolled out to thousands of enterprise users and a skill kept inside one small team call for different testing. That contrast is the reason behind a piece of advice on skills for Claude: how rigorously a skill gets tested should follow from how visible it is and from the quality it has to meet. The advice appears in the chapter on testing and iteration in Anthropic's Complete Guide to Building Skills for Claude.